A Claude Enterprise organization can see how many tokens each claude.ai Project used, with Projects identified by ID (values such as `claude_proj_...` or `chan_...`) and not by name. Two limits apply. Grouping or filtering by Project returns a 400 where the organization can't use this dimension, and a Project grouping is incompatible with both the `rbac_group_ids[]` filter and `group_by[]=rbac_group_id`. The breakdown comes from `group_by[]=claude_project_id` on Get Token Usage By Dimension, the Claude API's beta endpoint at `GET /v1/organizations/analytics/usage`.